**What happens to stopped sessions once I resume?**

*I paused one of our self-hosted Claude Managed Agents agents after a risk detection flag, applied the fix, and clicked **Resume**. Are the sessions that got stopped gone for good, or do they pick up again?*

A session that the pause stopped continues at its next message. So what gets it going again after the resume is a message arriving in that session. The block on new sessions is lifted too, and they can start again.

The sandboxes are the exception. Pausing ended the sandboxes of all of the agent's sessions, and resuming doesn't bring them back. If you haven't already, confirm the action with **Resume agent**, which follows the **Resume** click.